# Briefing: Listing, Viewing and Saving Records with Ex Parte

**Subject.** Ex Parte appears in the Claude marketplace as a plugin, also described there as a connector, and its audience is Ex Parte Enterprise users. According to the listing, those users can research U.S. patent litigation from within Claude, explore legal profiles, and read existing reports and available source documents.

**Listing tools.** Nine of the connector's tools have names that start with `list_`. Three mention cases: `list_recent_cases`, `list_entity_cases` and `list_case_dockets`. Patent records and reports are named in `list_patent_records` and `list_reports`. Another three are `list_law_firm_attorneys`, `list_entity_analytics` and `list_itc_attachments`. The ninth, `list_bookmarks`, shares its name with the bookmark feature described below.

**Cards.** The connector provides interactive cards for two kinds of subject, cases and firms. In the listing's words, "Interactive case and firm cards keep records and sources together."

**Bookmarks.** Saving is tied to its own permission. The bookmark permission is optional, and it lets a user save useful items.

**How the pieces relate.** Cases and firms are the subjects that appear both as cards and in the names of listing tools, the former in the three case tools and the latter in `list_law_firm_attorneys`. Reports appear both in the plugin's stated purpose, which refers to existing reports, and in the tool name `list_reports`.